A good prompt can be copied by any team, so compounding value for customers comes from elsewhere: the harness governing how agents operate, the brand context they use, and the decision history they build up. That is the argument of Alex Halliday, CEO of the marketing content platform AirOps. His company's version of such a harness sets an agent's knowledge, planning, actions available via MCP, brand and quality rules, and coordination with other agents and humans. It is a governed environment that AirOps layered over the Claude Agent SDK.